An `ant` CLI command in a separate terminal can unexpectedly run with organization-wide admin rights on Claude Platform. This happens because the active profile is shared across shells, and any client following it can act as an admin until the user switches back. An ordinary sign-in is limited to a single workspace, but the admin sign-in below is not, and it activates the `admin` profile:

```bash
ant auth login --profile admin --admin
```